`source` is a read-only nested attribute of the `anthropic_beta_skill` data source in the Anthropic Terraform provider. Its `type` string says where the Skill comes from and takes one of four values. `"custom"` means authored by the platform user and private to their workspace. `"anthropic"` means published by Anthropic, shared and read-only. `"anthropic_example"` marks an Anthropic-published sample Skill, and `"plugin"` marks a Skill resolved from an installed plugin.

```terraform
variable "skill_id" {
  type = string
}

data "anthropic_beta_skill" "example" {
  skill_id = var.skill_id
}

output "origin" {
  value = data.anthropic_beta_skill.example.source.type
}
```